A trial protocol may plan to break its results down by age, sex, race/ethnicity or another demographic characteristic, or it may explain why doing so is unwarranted, as with an intervention meant only for men or only for children. One or the other is requested, for primary and secondary endpoints alike, by Section 9.4.7 (Sub-Group Analyses) of FDA-Clinical-Protocol-Template.md. That file, a suggested format for Phase 2 and 3 IND/IDE trials funded by the NIH, ships with the clinical-trial-protocol skill in the anthropics/healthcare repository on GitHub.